# Quick answers: interface additions in Claude Desktop v1.26832.0 and v1.28929.0

**How did full screen on a Mac change?**
Claude Desktop v1.28929.0 (2026-08-11) adopted the standard macOS full-screen keyboard shortcut. The View menu also gained an Enter Full Screen and Exit Full Screen item.

**Which key ends voice mode?**
Esc. Version 1.26832.0 (2026-08-06) added it as a way to leave voice mode in the chat composer.

**Can a project be created from the "Add to project" menu?**
Yes. Version 1.26832.0 placed a "Start a new project" option in that menu, and choosing it opened the create-project dialog.

**What can be added from a suggestion card?**
A suggestion card is where the app presents a suggested skill or plugin. From v1.26832.0, two kinds of item could be added straight from the card: suggested skills in local sessions, and plugins from the user's personal marketplaces.

**How can the latest run of a Cowork scheduled task be flagged for later?**
Open the ⋮ menu on the scheduled task in the sidebar and choose Mark as unread, which applies to the latest run. The menu arrived in v1.26832.0.

**Why does a link in a Cowork live artifact ask before opening?**
Version 1.26832.0 introduced a confirmation that appears before such a link opens in the browser. The prompt came with a "Don't ask again" option that works per site.